# Worked example: how Pluto assigned its Claude Enterprise decision owners

Pluto is the example company in Claude Academy's course on deploying Claude Enterprise. It shows how to choose owners for the five rollout decisions by accountability and by what a person can commit, a method that works better than matching titles, which vary widely between companies.

**Structure & Identity: IT lead.** This decision about organizations and groups calls for the holder of the Owner role, the people who run the identity provider (Okta, Microsoft Entra ID and Google Workspace are examples), and those who know what the directory can express. Pluto's IT lead is all three. The material on the table is the proposed group structure and the directory groups it relies on.

**Access: IT lead, with a co-signer.** The person behind the directory and sign-in also decides surfaces and connectors. A connector that can write adds data risk, so the risk lead for Payments & Trust signs off on any connector grant that writes.

**Governance: AI Center of Excellence (CoE) lead.** The CoE owns change management and enablement, so how customizations spread is its function. The IT lead holds the settings behind the decision.

**Spend: the CFO's delegate.** The rollout draws on a budget line that this person holds.

**Visibility: risk lead for Payments & Trust.** This lead answers for data risk under Pluto's financial regulation.

Four people own five decisions at Pluto, with the IT lead owning two. Another company might concentrate more decisions in one person or give each its own owner, according to its size and rollout strategy.